**Q: When did Claude open up to all AWS customers on Amazon Bedrock?**

Anthropic announced on September 28, 2023 that Claude was generally available on Amazon Bedrock. General availability meant that every Amazon Web Services (AWS) customer could build with Claude from that point. Amazon Bedrock is the fully managed service that gives AWS customers secure cloud access to foundation models and tools for building generative AI applications. The September news followed an earlier step in April, when Anthropic announced its integration with Amazon Bedrock. Anthropic described the general availability as advancing its work in helping enterprises responsibly integrate transformative AI.